**Why steps planned beside a question are dropped in Claude Code**

A user who answers a question from Claude in Claude Code gets a fresh decision based on that answer, not the steps that Claude had lined up beforehand. Any other actions planned in the same reply as the question were stopped from running, and Claude chose again with the reply in hand. This handling of questions arrived on December 10, 2026, in version 2.1.345 of Claude Code.